Two colleagues at a ferry operator compare their cURL scripts for generating timetable announcements and notice a mismatch. One request body carries a version string that starts with "vertex", while the other has a plain date. Each suspects the other made a mistake.

Neither did. For Claude Models on Google Cloud (Google managed), the `anthropic_version` field in a cURL request accepts `vertex-2023-10-16` or API version `2026-10-21`. Both of these lines are valid:

```json
"anthropic_version": "vertex-2023-10-16"
```

```json
"anthropic_version": "2026-10-21"
```

Whichever value the ferry team picks, the field belongs in the request body and not in a header. The same body leaves out `model`, because the Agent Platform endpoint URL names the model. Developers who use the Anthropic SDK skip this choice, as the SDK sets `anthropic_version` for them.